**Timeline: Code with Claude 2026, from announcement to Tokyo**

This timeline follows the plan that Anthropic published for the 2026 edition of Code with Claude, its developer conference. Entries after March 18, 2026 describe what was scheduled as of that date.

- **The previous year.** Code with Claude launched in San Francisco, according to Anthropic.
- **March 18, 2026.** Anthropic announced that the conference would be held that spring in San Francisco, London and Tokyo. Applications for in-person seats opened the same day. Space was limited in all three cities, and Anthropic said that a random drawing would select the attendees.
- **Early April 2026.** Two things were due in this period. Applicants were to be notified of the outcome, and a preview of the full agenda was to appear. Anthropic had already said that the agenda held an expanded set of technical sessions and talks, given by its engineers and by developers at startups and enterprises shipping with Claude.
- **May 6, 2026.** The San Francisco event was scheduled for this date, making it the first of the three.
- **May 19, 2026.** London was to follow, thirteen days after San Francisco, as a first-time host city.
- **June 10, 2026.** The last date on the schedule belonged to Tokyo, which was also new to the conference.

On this plan, applicants would learn the result of the drawing about a month before the San Francisco date.